Rosa runs a flower shop and has been working through an online course about using AI in her business, a little each evening after closing. She has reached the end and wonders what stands between her and finishing. She fears a long exam or a written project.

Her course, AI Fluency for Small Businesses on Claude Academy, ends with a final course quiz of 7 questions. The quiz is listed as taking 5 minutes. Its questions go back over the 4D Framework, which the course applies to research, business data and everyday workflows, along with the framework's loops and the course's guidance on AI use policies. Rosa needs a score of 80% or higher to pass, and passing adds a completion badge to her account.